**Q: How should I decide which tools an agent can call, and where do I enforce it?**

Use tool allow-listing, as Anthropic's "Zero Trust for AI Agents" guide recommends. Keep an explicit list of permitted tools for each agent function instead of allowing any tool that becomes available. Apply deny-by-default, so an invocation of an unlisted tool is rejected.

The mechanics depend on the agentic framework: some require you to provide tools to the agent explicitly, while others keep them in a resource pool. Either way, the guide wants control on two fronts. The first is directly at the agent level, with allow/deny permissions. The second is outside the agent level, in case the agent or its environment is compromised.